A trader reads only the front of any research note and wants the verdict and the main numbers there. The report template in the earnings command of the equity-research plugin, in Anthropic's anthropics/financial-services repository, puts them on page 1. The header carries the rating and the new and prior price target:

```
Rating: BUY | Price Target: $XXX (from $XXX)
```

Below it comes a key takeaways list, then a results snapshot table with columns for Metric, Actual, Consensus and Beat/Miss. Its rows are revenue, earnings per share (EPS) and gross margin, with differences shown as `+X.X%`, `+$X.XX` and `+XXbps`, the last in basis points. These values are placeholders. The README notes that the repository's agents draft work for qualified review and do not make investment recommendations.